A developer whose project lives inside Windows Subsystem for Linux (WSL) has two ways to give the agent in Claude Desktop on third-party (3P) a workspace folder with those files. One is to copy them into a local Windows folder and attach that. The other leaves them in place: assign a drive letter to the distribution's UNC path and attach the resulting mapped drive. That path takes the form `\\wsl.localhost\<distro>` or `\\wsl$\<distro>`.